**I believe Claude in Excel picked up pivot table editing with the Opus 4.6 update. True? Anything else?**

True. With the February 5, 2026 update that brought Claude Opus 4.6 to Claude in Excel, Anthropic added support for pivot table editing, chart modifications, conditional formatting, sorting and filtering, data validation, and finance-grade formatting. Anthropic also said it had made the product better at planning and at clarifying assumptions with users, especially as a task becomes more complex.

Two usability improvements arrived as well: auto-compaction for long conversations and drag-and-drop multi-file support. Anthropic said these mean much less copying and pasting between tabs.